**What per-token prices should I plug in for Opus 5.5, Sonnet 5.5 and Haiku 5.5 when comparing configurations?**

The Claude Cookbook's latency optimization notebook uses these list prices, in dollars per million tokens, as of October 16, 2026:

| Model | Input | Cache write | Cache read | Output |
|---|---|---|---|---|
| Claude Opus 5.5 | $4.00 | $5.00 | $0.20 | $20.00 |
| Claude Sonnet 5.5 | $2.00 | $2.50 | $0.10 | $10.00 |
| Claude Haiku 5.5 | $0.10 | $0.125 | $0.01 | $0.50 |

Cache writes and cache reads are the two rates that come with prompt caching, which avoids reprocessing the same prompt prefix. Each model has its own cache read price, so use the row for the model you call. These are standard-speed rates and a snapshot of that date.